A developer at a community hospital reads through the server list of Anthropic's healthcare package, copying down web addresses. She finds five, but two entries have none, and she wonders whether something is missing.

Nothing is missing. In the Claude for Healthcare plugin, from the GitHub repository anthropics/healthcare, the MCP servers named Contracts Analyzer and FHIR have no hosted URL. The README lists each of them as "bundled with the plugin (local stdio)". That means they ship inside the plugin and run locally, communicating over stdio (standard input and output) rather than at a web address. The plugin's other five servers, CMS Coverage, ICD10 Codes, NPI Registry, Clinical Trials and PubMed, are the hosted ones with URLs. For Contracts Analyzer and FHIR, she can simply record that they are local.